The second parameter of `jsonSchemaOutputFormat()` in the Claude TypeScript SDK is optional and controls schema transformation for structured outputs, the feature that makes Claude's response follow a JSON schema. Omit it and the helper transforms the schema just as `zodOutputFormat()` does. Supply `{ transform: false }` and the schema goes out unchanged.

```typescript
jsonSchemaOutputFormat(schema);                       // transformed (default)
jsonSchemaOutputFormat(schema, { transform: false }); // sent unchanged
```